Marcus, a brand manager, has his exported graphics and reference files in one folder and has typed "check these for problems." He hasn't sent it, because he suspects it says too little.

A brand audit prompt in Claude Cowork does four things. It names the reference files, lists what to flag, asks for grouping by violation type, and asks how many assets passed. For example:

```
Audit every PNG and JPG in this folder against brand-meridian-2025-q2.pdf and legal-required-copy.txt.

Flag:
- the old 2024 logo
- off-brand hex codes (#0052B3 instead of #004B9F, #D4AF37 instead of #C9A961)
- missing or undersized legal copy

Group by violation type. For each one give me filename, issue, guideline value, asset value, and confidence. End with how many assets passed all checks.
```

Marcus swaps in his own file names, logo version and color codes, with each off-brand hex value paired with the approved one.